**`DISABLE_PROMPT_CACHING*` variables and the Claude Code startup warning**

`DISABLE_PROMPT_CACHING*` stands for the Claude Code environment variables whose names begin with `DISABLE_PROMPT_CACHING` and that disable prompt caching. Claude Code 2.1.108, released April 14, 2026, added a warning tied to them: when prompt caching was disabled through these variables, Claude Code displayed the warning at startup.